**Three lines of settings for Azure Key Vault**

Sending new vault credential secrets from self-hosted Claude Managed Agents to Azure Key Vault takes three settings. The server needs the key vault's URL, a name prefix that you reserve for its secrets, and the kind of secret manager. In the settings file these are `vault_url`, `prefix` and `type`, and the type value is `azure_key_vault`. All three sit under `secret_store`:

```yaml
secret_store:
  type: azure_key_vault
  vault_url: https://my-vault.vault.azure.net
  prefix: cma-server-prod--
```